cubic, a code review platform powered by Claude, delivered a first review in 2 minutes instead of 2 hours, according to Anthropic's customer case study on the company. The case study presents this as a 60x faster feedback cycle. The figure measures how long developers wait for the first review of their code. For the platform, cubic chose Claude Sonnet 4.